**Triage by owner: who can fix each error in signing in with Claude**

Signing in with Claude (beta; details can change) uses the same OAuth protocol errors as Linked billing, minus those about billing, and some cases have sign-in-specific handling. Sorting those cases by who can act shortens the handoff.

**The developer who owns the request code**
- An error page without a redirect, caused by a missing or invalid parameter in a standard authorization request: correct the request.
- `invalid_scope` on a refresh: it asked for something the person never approved, so omit `scope` or list approved scopes only.
- `unauthorized_client` from the revocation endpoint: a public client (one that sends no client assertion) passed `connection_id` or `user_profile_id`. Pass `token`.

**Whoever manages the app's Permissions tab**
- A scope not allowed for the app: this shows as a no-redirect error page on a standard request, or as `invalid_scope` from the pushed authorization request (PAR) or token endpoint. Turn the scope on, or have the developer drop it.
- `invalid_client` on a refresh: if the client assertion is fine, **Offline access** might be off. Re-enabling it revives refresh tokens that were still valid.
- `unauthorized_client` on a code exchange, when **Offline access** went off after the person approved a request with `offline_access`: re-enable it. The refusal doesn't consume the code, so the app can resend it until it expires.

**The person signing in**
- `invalid_grant` on a refresh: the refresh token expired or became invalid, and the app needs to sign them in again.

**The Anthropic account team**
- `unauthorized_client` on a code exchange for any reason other than the **Offline access** change.